At a property agency, nobody can log in to the listings service from chats, and Oona, the administrator, needs a checklist.

The service is a plugin's remote MCP (Model Context Protocol) server in Claude Desktop on 3P. Signing in to it outside **Code** has these main requirements:

- **Device**: `disableDeepLinkRegistration` is unset or `false`, and users' browsers may open `claude://` links.
- **Server entry**: the plugin's `.mcp.json` omits `oauth.clientId` and `headersHelper`, and neither `url` nor `headers` contains a `${…}` placeholder.
- **Authorization server**: it supports dynamic client registration and accepts the redirect URI `claude://claude.ai/mcp-auth-callback/sdk`.

If the listings server can't meet them, Oona should replace it with a managed MCP server. That is a `managedMcpServers` entry with the same `url` or name as the plugin's server, which Claude Desktop uses in its place.